# How to check on and adjust a scheduled task in Claude

Scheduled tasks let Claude repeat a job on a cadence or run it when you ask, and they come with the Pro, Max, Ultra, Team, and Enterprise plans. All the upkeep happens on one page. These steps use a Friday report as the example.

1. **Open the page.** Select **Scheduled** in the left sidebar or under **Explore**. You can also go directly to claude.ai/scheduled-task.
2. **Find the task.** The page lets you view every scheduled task you've created, so look for the Friday report among them.
3. **Review its runs.** Upcoming runs show what is due, and past runs show what has already happened. Each scheduled task runs as its own session, and you review the results as you would for any other task.
4. **Edit what needs changing.** Open the task to rewrite its instructions or to change its cadence, for example from weekly to weekdays.
5. **Change the approval mode if you need to.** The approval mode governs whether Claude asks before using tools. In Auto, for instance, runs use tools without asking first. You can edit the mode on the web and in Claude Desktop, provided your account has modes to choose from.
6. **Try it now.** Run the task on demand to see the effect of your edits without waiting for Friday.
7. **Put it on hold when the report isn't needed.** Pause the task from the same page, and resume it there later.

If your message box shows **Chat** and **Cowork**, you have the legacy layout. There, Manual is labeled **Manually approve** and Auto is labeled **Automatically approve**.